A chat reply claiming that a lesson plan contains something does not earn a pass, because the content has to appear in the attached documents themselves. Only criteria in the `M` (Model Scaffolding) category are graded against the model's final chat response, and every other criterion is graded against the files. The judge is given the documents, that chat response and a rubric. These instructions belong to the sample LLM-as-judge system prompt in the evals README of anthropics/k12-teacher-skills.